# Reference card: images, mounts and startup in the quickstart stack

Three containers make up the local quickstart for MCP tunnels on Claude Platform (research preview), which connects Claude to a private MCP server using Docker Compose. The proxy and `cloudflared` form the tunnel stack, and `hello-mcp` is a sample server that runs beside them.

| Service | Image | Pinned by sha256 digest | Restart policy |
|---|---|---|---|
| `mcp-proxy` | `us-docker.pkg.dev/anthropic-public-registry/images/mcp-proxy` | Yes | `unless-stopped` |
| `cloudflared` | `cloudflare/cloudflared` | Yes | `unless-stopped` |
| `hello-mcp` | `python:3.13-slim` | No | `unless-stopped` |

Two of the services mount files from the host, and every mount ends in `:ro`, meaning read-only:

```yaml
mcp-proxy:
  image: us-docker.pkg.dev/anthropic-public-registry/images/mcp-proxy@sha256:d243d30642d39857a0579e465cb3b9bf3ae7c1141e83143bb6856777a31467a5
  volumes:
    - ./config/mcp-proxy.yaml:/etc/mcp-gateway/config.yaml:ro
    - ./data:/data:ro
  restart: unless-stopped

hello-mcp:
  image: python:3.13-slim
  working_dir: /app
  volumes:
    - ./hello_server.py:/app/hello_server.py:ro
  command: sh -c "pip install --quiet mcp && python hello_server.py"
  restart: unless-stopped
```

The proxy's first mount delivers its configuration to `/etc/mcp-gateway/config.yaml`, and its second delivers the TLS certificate and key. The sample server's single mount puts its Python script, `hello_server.py`, into the working directory `/app`. Its command installs the `mcp` package and then runs that script.

On Windows PowerShell, the Compose file is created from a single-quoted here-string, a multi-line text block written as `@'...'@`, which is piped to `Set-Content -NoNewline -Encoding ascii -Path docker-compose.yaml`. The proxy's `config/mcp-proxy.yaml` goes through the same `Set-Content` options but uses the double-quoted `@"..."@` form, with `$env:TUNNEL_DOMAIN` standing for the tunnel's domain.